**How to run a first `/seo-audit` with no SEO tools connected**

The `/seo-audit` skill belongs to the Marketing plugin in Anthropic's anthropics/knowledge-work-plugins repository and audits a site's search engine optimization (SEO).

**Step 1: install the plugin.**

```bash
claude plugin marketplace add anthropics/knowledge-work-plugins
claude plugin install marketing@knowledge-work-plugins
```

**Step 2: start the skill.** Run `/seo-audit` with arguments that follow the hint `<url or topic> [audit type]`. A plain request for an SEO audit, keyword research, content gap analysis, a technical SEO check or a competitor SEO comparison also triggers it.

**Step 3: supply the inputs.** Give the URL or domain, or a topic or keyword when running in keyword research mode, together with the audit type. Target keywords or topics and competitors are optional. The skill tells Claude to ask before proceeding when inputs are not provided.

**Step 4: read the keyword research with its limits in mind.** When tools are not connected, Claude is instructed to research the keyword landscape with web search. It is also told to note that connecting an SEO tool like Ahrefs or Semrush via MCP (the Model Context Protocol) gives more precise volume and difficulty data and auto-populates the audit with ranking data. Keyword opportunities are classified by search intent as informational, navigational, commercial or transactional.

**Step 5: review the on-page checks.** These apply to key pages, meaning the homepage, top landing pages and recent blog posts. Title tags should be present, unique, within 50-60 characters and include the target keyword. Meta descriptions should be present, compelling, within 150-160 characters and include a call to action.